**How does a company get into the Claude Partner Network, and what does it get out of joining?**

A company joins the Claude Partner Network by applying. The network is Anthropic's program for partners that are building an enterprise AI practice, and Anthropic frames it around the AI practice that a partner's own customers are asking for. Members are offered three kinds of backing: training, technical support, and co-investment. Anthropic's partners page at claude.com/partners carries the invitation under the heading "Join the network," with the instruction "Apply to the Claude Partner Network." Organizations that already work with Anthropic have a separate entry point, the Partner Portal, where they log in for resources, templates and playbooks.